**`BetaManagedAgentsAgent` as the return type of Archive Agent**

`BetaManagedAgentsAgent` is the object that the Claude API returns from its beta Archive Agent endpoint, `POST /v1/agents/{agent_id}/archive`. The object represents a Managed Agents `agent`. In the example 200 response, its `type` field identifies it as such:

```json
"type": "agent"
```

The same example object also holds the agent's `id`, `name`, `model` and other fields.